Ask Aya is described by Alistair Stephenson, Chief Strategy and Impact Officer of the National Domestic Workers Alliance (NDWA), as the organization's AI support system, "built by and for domestic workers." He told Anthropic that it exists to help a nanny, a cleaner, or a home care worker navigate a hard workplace moment and self-advocate when they are "alone, unsure, or afraid to ask someone else."